Gabriela recruits physicians. After a conference she has a note with a first name, the start of a surname, "oncology" and "Texas", but no identification number to look up.

The `npi_search` tool of Claude's NPI Registry connector finds US healthcare providers when the National Provider Identifier (NPI) is unknown. Its queries can combine first and last name, organization name, location (city, state or ZIP) and specialty/taxonomy descriptions. It also supports wildcards and name alias expansion, and wildcards suit a note with only part of a name. Gabriela tells Claude what she has, giving the first name, the partial surname, the state and the specialty, and asks it to find matching providers in the registry. After she identifies the right person and NPI, the connector's `npi_lookup` tool can retrieve the complete record by that number.